**Getting token values before a Claude Tag gateway is deployed**

A gateway, the service that verifies Claude Tag's identity tokens in front of your internal systems, gets deployed first and registered afterward. Its configuration values are available before it has an address. On the **Federated agent access** page, go to **Gateways**, click **Connect a gateway**, take the **Issuer**, **JWKS URL**, **Subject prefix** and **Control subject** rows, then leave with **Cancel**. Your organization ID is listed there as **Tenant ID for tokens**. All of these rows belong to the card titled **Set your gateway to accept these values**.